**The Questrade Plugin for Claude: An Overview**

Questrade is a plugin listed in the Claude marketplace. It connects Claude to a user's Questrade brokerage account so that the user can check their portfolio, get real-time market data, and explore trades. The connection is provided by the Questrade MCP server, which, according to the listing, gives Claude a natural-language interface to the account. The user asks in ordinary words, and the work of reading the portfolio, getting live market data and discussing potential trades happens through conversation.

The server lists 24 tools, the named operations that it makes available to Claude. Two groups of them line up by name with the first two purposes of the plugin.

Checking a portfolio matches the eight account and portfolio tools. They are `list_accounts`, `get_portfolio`, `get_positions`, `get_balances`, `get_balance_sheet`, `get_balance_sheet_account`, `get_account_activities` and `get_order_history`. Seven of these names begin with `get_`, and one begins with `list_`. Three of them mention balances: one names balances directly, and two name a balance sheet.

Getting market data matches a smaller group of four tools: `get_quotes`, `get_historical_data`, `get_option_chain` and `get_option_expiries`. Half of this group is named for options, one tool for chains and one for expiries, while the other two are named for quotes and historical data.

Together these two groups account for 12 of the 24 tools on the Questrade MCP server.